Kwame administers Microsoft Entra ID for a company whose Conditional Access policies check the device during sign-in. He is rolling out Claude Desktop to Windows, macOS and a few Linux machines and wants a sign-in method that can pass those policies.

Claude Desktop on 3P offers one: set `inferenceIdpAuthFlow` (since version 2.7032.0) to `broker`. The sign-in then runs through the operating system's Microsoft Entra broker, which is Web Account Manager on Windows and Company Portal on macOS. This flow can satisfy Conditional Access device and token-protection policies. It does not work on Linux, so his Linux machines cannot use it.

`broker` needs Microsoft Entra ID. In `inferenceIdpOidc`, the object that describes the identity provider, Kwame sets `issuer` to his tenant's address:

```
https://login.microsoftonline.com/{tenant-id}/v2.0
```

He also adds the redirect URIs to the Entra ID application registration.